A paid Claude subscriber (Pro, Max, or Ultra) who wants a ceiling on pay-as-you-go charges each month can click "Adjust limit" in Settings > Usage to set a monthly spend limit, while one who prefers no spending restriction selects "Set to unlimited." To have the usage credit balance topped up automatically when it falls below a chosen threshold, the subscriber enables auto-reload, which is a web-only setting. Notifications on nearing usage credit limits come from usage alerts.